**New to tool use here. How does my code tell whether Claude has finished answering or still wants a tool run?**

Check `response.stop_reason` on the response from `messages.create`. The Python loop in the Claude Cookbook recipe "Tool search with embeddings" (November 24, 2025) branches on it. The value `"end_turn"` leads the loop to print the text blocks as the final answer and stop. The value `"tool_use"` leads it to process the tool calls and gather their results for the next request.

```python
if response.stop_reason == "end_turn":
    for block in response.content:
        if block.type == "text":
            print(f"ASSISTANT: {block.text}")
    break

if response.stop_reason == "tool_use":
    tool_results = []
    # handle each tool_use block and append one tool_result for it
```

This code sits inside the recipe's turn loop, so `break` ends the conversation. For any other value, the recipe prints "Unexpected stop reason" and exits the loop.